A freelance developer is building a yoga studio's site, where students enter live classes and the instructor opens them. She is listing which values each kind of user needs, and wonders whether the instructor needs anything extra.

For the Zoom Meeting SDK, the Zoom plugin in Anthropic's knowledge-work-plugins repository lists six auth inputs in its reference "Forum-Derived Top Questions (Meeting SDK)": `sdkKey`, `sdkSecret`, `meetingNumber`, `role`, `zak` and `passcode`. Two carry conditions. `sdkSecret` is kept on the server only, so it does not belong in the studio's browser code. `zak` applies when starting a meeting as host. The instructor, who starts the class as host, is therefore the case where `zak` comes in, while students join as participants. Checking which of these inputs are on hand is one of the reference's first routing questions.